**Inspect, repoint or remove: three things to do with one plugin ID**

With a plugin's ID in hand, a Claude Enterprise administrator's script has three operations on the plugin itself. Reading it takes the `read:plugins` scope and is `client.organization.plugins.retrieve(...)` in the Python SDK. Choosing which version members receive takes `write:plugins` and is `client.organization.plugins.update(...)`. Erasing it permanently also takes `write:plugins` and is `client.organization.plugins.delete(...)`. Over HTTP these are `GET`, `POST` and `DELETE`, in that order, all sent to the same Plugins API path, `/v1/organizations/plugins/{plugin_id}`.